Pruning a work queue after Anthropic's Compliance API returns 404 for a `claude_artifact_version_...` or `claude_gen_file_...` ID starts with a lookup of the chat that produced the item. Two signals show that the content is gone and the ID can be dropped: an activity of type `claude_chat_deleted` naming that chat, or a value in the chat's `deleted_at`. When neither signal is present and the lookup itself ends in a 404, the next step is the fix for `Chat conversation not found`.